**A "Case Practice" Project in Claude**

A Project in Claude can hold all of a learner's consulting case work in one place, for example under the name "Case Practice". Keeping everything there makes it possible to compare across cases and see progress over time. With Memory in Projects, Claude can remember and track the learner's level of understanding and give more targeted feedback, such as identifying the concepts or frameworks the learner often struggles with.